# Code review: an organization admin tool using the Anthropic Go SDK beta

The submitted Go code calls beta services under `client.Beta.Organization`:

```go
var hook *anthropic.BetaOrganizationWebhookEndpoint
hook, err = client.Beta.Organization.Webhooks.New(ctx, newParams)

var hooks *pagination.PageCursor[anthropic.BetaOrganizationWebhookEndpoint]
hooks, err = client.Beta.Organization.Webhooks.List(ctx, hookListParams)

ws, err := client.Beta.Organization.TelemetryDestinations.Workspaces.Add(ctx, destinationID, addParams)
```

**The type of `hook` is wrong.** `Webhooks.New` posts `anthropic.BetaOrganizationWebhookNewParams` to /v1/organizations/webhooks and returns `*anthropic.BetaNewOrganizationWebhookEndpoint`. The declared type, without `New` in its name, is what `Get` and `Update` return.

**`hooks` uses the wrong page type.** For GET /v1/organizations/webhooks the SDK returns `*pagination.Page[anthropic.BetaOrganizationWebhookEndpoint]`. `pagination.PageCursor` is what the lists of telemetry destination workspaces and project tag keys use.

**`Add` receives the wrong ID.** This line compiles because both IDs are strings, yet the positional argument of `Add` is `workspaceID`. The same holds for `Remove`. They send POST and DELETE respectively to /v1/organizations/telemetry_destinations/{destination_id}/workspaces/{workspace_id}. `Add` returns `*anthropic.BetaTelemetryDestinationWorkspace`, and `Remove` returns `*anthropic.BetaDeletedTelemetryDestinationWorkspace`. Among the three workspace methods only `List` takes `destinationID` positionally. It pairs that ID with `anthropic.BetaOrganizationTelemetryDestinationWorkspaceListParams` for GET /v1/organizations/telemetry_destinations/{destination_id}/workspaces.

Corrected version, with a workspace listing added for comparison:

```go
var hook *anthropic.BetaNewOrganizationWebhookEndpoint
hook, err = client.Beta.Organization.Webhooks.New(ctx, newParams)

var hooks *pagination.Page[anthropic.BetaOrganizationWebhookEndpoint]
hooks, err = client.Beta.Organization.Webhooks.List(ctx, hookListParams)

ws, err := client.Beta.Organization.TelemetryDestinations.Workspaces.Add(ctx, workspaceID, addParams)

var all *pagination.PageCursor[anthropic.BetaTelemetryDestinationWorkspace]
all, err = client.Beta.Organization.TelemetryDestinations.Workspaces.List(ctx, destinationID, wsListParams)
```

`addParams` stays an `anthropic.BetaOrganizationTelemetryDestinationWorkspaceAddParams`. A matching removal would use `anthropic.BetaOrganizationTelemetryDestinationWorkspaceRemoveParams`.